**Product manager here. Engineering wants to request `offline_access` in our Sign in with Claude flow and says it's purely a back-end change. Will users notice anything?**

They will. Once `offline_access` is part of the `scope` in the authorization request, the approval page that users see at `auth.claude.com` asks them to let your app keep this access without signing in again. Engineers request that scope to receive a refresh token, which lets the app get a new ID token later without sending the user back to Claude. The app also needs **Offline access** turned on in its **Permissions** tab. Because signing in with Claude is in beta, this behavior can change before the beta ends.